**Reading metadata, changing it and listing children in Zoom Docs**

An integration that wants a Zoom Docs file's metadata sends GET to the file's path, and it sends PATCH to the same path to change the metadata. Appending `/children` to a GET request lists all children of the file.

```
GET https://api.zoom.us/v2/docs/files/{fileId}
PATCH https://api.zoom.us/v2/docs/files/{fileId}
GET https://api.zoom.us/v2/docs/files/{fileId}/children
```

In the Zoom Docs API inventory kept by the Zoom plugin in Anthropic's knowledge-work-plugins repository, these operations are named, in order, `QueryFileMetadata`, `ModifyMetadata` and `ListAllChildren`.